**How to retry a refused request with a fallback credit token (beta Messages API)**

When a model refuses a request to `POST /v1/messages`, the response's `stop_details` may include `fallback_credit_token`. This opaque code refunds the cache-miss cost of retrying the refused request on the fallback model.

1. **Read the token.** A `null` value means the refused model isn't eligible for a fallback credit.
2. **Act within 5 minutes.** The token expires 5 minutes after the refusal.
3. **Check `fallback_has_prefill_claim`.** It is set only when a token is present, and it selects between two retry forms.
   - `true`: send the same body plus one appended `assistant` message. Its content is the refused response's `content`: the partial text and paired server-tool blocks, with trailing whitespace stripped from the final text block and unpaired `tool_use` blocks omitted. The token authorizes this turn as an assistant-prefill continuation, even on models that otherwise disallow prefill.
   - `false`: resend the original body unchanged, including `system`, `messages`, `tools` and other render-shaping fields. Either nothing continuable was produced, or the request uses `output_format` or a `tool_choice` that forces tool use.
4. **Attach the token** as `fallback_credit_token` on the retry request.
5. **Send from the same workspace and platform** as the refused request. A mismatch returns a 400.
6. **Handle a 400.** If the appended form is rejected despite `true`, resend the original body with the token. If the request used `output_format` or a forced `tool_choice` and server tools (MCP connector tools included) had already executed before the refusal, neither form may work. When the exact-body retry then returns a 400 saying the token must be redeemed by continuing the partial response, discard the token and retry without it.

Sending the token again for a prefix that is already warm is allowed, but it earns no additional credit.